What went wrong decides how a Swift app can identify an error from Claude for Foundation Models (beta). A permission error or an invalid request has a type the package keeps non-public, so the app uses a general `catch` and reads the Claude API's message from `localizedDescription`. A request that outlasts the configured timeout is matchable as `LanguageModelError.timeout`. Failed authentication is matchable too, as `ClaudeError.attestationFailed` for apps using Apple's App Attest service and as `ClaudeError.missingCredential` otherwise.

```swift
do {
  let response = try await session.respond(to: prompt)
  print(response.content)
} catch {
  print(error.localizedDescription)
}
```